**Telling blocked users where to ask for help**

Staff at an advertising agency keep emailing the wrong people when Claude refuses an upload or prompt. The developer of the agency's AI security server has been pasting a help desk address into every denial reason it returns.

Inference hooks, the Claude Enterprise feature that holds requests for that server's verdict, have a setting for this. **Custom blocked prompt message** takes up to 500 characters, typically who to contact or where to request an exception, and appends them to the error shown when a request or file is denied. The user sees:

```
<deny_reason from your server, when present>

<custom blocked prompt message>
```

The `deny_reason` is per request, and a blank line separates the two parts. Without custom text, a built-in default directs users to contact their administrators. Switching the appended message off leaves only the `deny_reason`.